**Beginner in Python here. `client.beta.sessions.events.stream(...)` hands me an object, and I can't work out how to get Managed Agents events out of it or route them.**

Treat it as a context manager. Enter it with `with`, iterate it with a `for` loop, and dispatch on each event's `type` string using `match`:

```python
with client.beta.sessions.events.stream(session.id) as stream:
    client.beta.sessions.events.send(
        session.id,
        events=[{"type": "user.message", "content": [{"type": "text", "text": task}]}],
    )
    for event in stream:
        match event.type:
            case "workflow_run.created":
                print(event.workflow_run_id)
            case "session.status_terminated":
                break
```

`session` is your Managed Agents (beta) session and `task` is the request text, sent after the stream is open. A full client for dynamic workflows adds cases for `workflow_run.status_ended`, `agent.custom_tool_use` and `session.status_idle`.